The Spend Limits API is the tool for setting a spend limit on each member of an organization. It does a different job from the Usage and Cost Analytics API's reports by project and project tag, a beta feature for Claude Enterprise organizations. Those reports break down usage and cost by claude.ai project or by a project's tag value, and they aren't the way to set member limits.